**Q: Zoom sends a URL check to my bot's endpoint. What does the Zoom plugin's chatbot example send back?**

That check is the `endpoint.url_validation` webhook event. In the Zoom plugin's Team Chat chatbot example, the `handleUrlValidation` function reads `plainToken` from `req.body.payload` and computes an HMAC-SHA256 of it, keyed with the webhook secret token held in `ZOOM_VERIFICATION_TOKEN`. The hex digest becomes `encryptedToken`. Both values go back as JSON with HTTP 200.

```javascript
const { plainToken } = req.body.payload;

const encryptedToken = crypto
  .createHmac('sha256', process.env.ZOOM_VERIFICATION_TOKEN)
  .update(plainToken)
  .digest('hex');

return res.status(200).json({
  plainToken,
  encryptedToken
});
```

If URL validation fails, the guide's troubleshooting advice is to make sure the endpoint returns both `plainToken` and `encryptedToken`.